**Q: Should a Claude for Manufacturing skill pass the `db` capability on every publish so the dashboard can read its records?**

A: No, on two counts. The skill declares it only when creating the live dashboard:

```
capabilities: {db: {}}
```

On an update, the plugin's rules say to omit `capabilities` so the page keeps what it already has. The declaration also isn't there for the page to read records. It gives the records somewhere to live, in the artifact's own database. The skill reads those records during its run and bakes the computed numbers into static HTML, and the page never calls the database when opened.